Once a Claude Tag credential covers, say, `api.example.com`, avoid covering those requests a second way. In some channels, Claude's call may be sent with the credential stripped, and nothing at setup time warns you, because the beta Claude Tag API for Claude Enterprise organizations permits the combination. The thing to leave out is an allow entry matching what the credential already matches.